# Glossary of Claude API thinking fields and their limits

**`between_tools`.** A value of `thinking.type` that only Claude Sonnet 5.5 accepts, and that model's way of turning thinking off. Effort must be `high` or lower, `thinking` may hold no other field, and effort may not change per message. At `xhigh` or `max`, or on a different model, it draws a 400 and `thinking` should be omitted. Keeping thinking on at a lower effort is the alternative on Claude Sonnet 5.5.

```json
{"thinking": {"type": "between_tools"}}
```

**`block_binding`.** A field of `thinking` gated by the beta header `thinking-binding-controls-2026-08-01`. Sent without the header, it produces the 400 `block_binding: Extra inputs are not permitted`. Where that beta is not offered, drop the field and recover from signature errors by strip-and-retry, which removes thinking blocks from the history and resends it.

**`budget_tokens`.** A thinking budget taken by older models. It must be strictly less than `max_tokens`; an equal or greater value is a 400.

**`disabled`.** A value of `thinking.type` accepted by Opus 4.7 and Opus 4.8. Fable 5/5.1/5.2, Claude Opus 5.5, Claude Opus 5.6, Claude Sonnet 5.5 and Claude Sonnet 5.6 reject it with a 400. For Fable 5/5.1/5.2, send no `thinking` parameter at all.

**`prefix_mismatch_behavior: "drop_block"`.** A way to recover from the 400 `Invalid signature in thinking block ... bound to a different conversation`, which follows replaying edited history with thinking blocks. Thinking must be on for it to apply, which excludes Claude Sonnet 5.5 in `between_tools` mode.